# Checklist: a manual pass over an MCP server in the MCP Inspector web client

Run through these checks in the MCP Inspector's graphical web client before handing an MCP server to others. Each tab appears only when the server offers the matching feature.

**Prompts**
- [ ] Every prompt template is listed with the arguments you expect.
- [ ] After you supply arguments, the rendered messages read as you intended. Previewing them here is the fastest way to confirm a prompt.

**Resources**
- [ ] Resources and resource templates show sensible MIME types and descriptions.
- [ ] Selecting a resource reads its content.
- [ ] **Subscribe** is present if the server supports subscriptions. The mechanics differ between the legacy and modern protocol eras.

**Tools**
- [ ] Identical arguments give consistent results. Call a tool, then press **Re-run** on that call in the **History** panel, which puts its arguments back in the form and sends them once more.
- [ ] Differences between calls are the ones you expect. Tick two runs and choose **Compare** for a diff that covers both arguments and results.
- [ ] Finish these comparisons before you disconnect or switch servers, since either action clears the history.

**Events** (modern-era connections to servers that declare `io.modelcontextprotocol/events`)
- [ ] Each subscription's card shows the expected mode, state and current cursor.
- [ ] The tallies of events, gaps, errors, reconnects, duplicates and invalid payloads look right.
- [ ] **Stop** and **Resume** behave as expected, and **Remove** clears subscriptions you no longer need.
- [ ] In the Occurrences log, newest first, payloads pass schema validation according to their badges. They are shown as inert JSON text among gap, error, reconnect and termination markers, and **Filter Log** isolates one subscription.